**Decision guide: buy, build or combine AI agents**

An organization can buy pre-built agents, build its own, or do both. Anthropic's 2026 State of AI Agents Report measured how often each route was chosen and described its trade-offs.

**Buy off the shelf when a fast start matters.** About one in five organizations (21%) relied on pre-built agents. The report notes that these get teams running quickly but often lack the customization required for specific workflows or proprietary systems.

**Build when control and differentiation justify the effort.** A similar share (20%) built their own agents with APIs, open-source models or developer toolkits that require coding expertise. Fully custom builds offer control and differentiation but need significant engineering investment, according to the report. Startups and SMBs took this route most often, at 25%, against 20% of mid-market companies and 18% of enterprises.

**Combine the two when neither covers everything.** The hybrid approach, buying off-the-shelf solutions while also building internally with APIs or developer toolkits, was the most common at 47%. It rose with company size, from 33% of startups and SMBs to 47% of mid-market companies and 54% of enterprises. The report says most organizations use pre-built agents where they work well and spend development resources only where customization creates meaningful advantage.

**Consider the scope of the work.** The same report argues that moving from task automation to process orchestration changes both the use case and the value proposition. It holds that organizations mastering multi-stage, cross-functional deployments can gain speed, consistency and scale that simple automation can't deliver.